**What triggers server-side fallback**

Server-side fallback, a beta feature of the Claude Messages API, acts when a safety classifier declines a request. The API then runs the request again on a fallback model, provided that the refusal's category isn't one of those excluded from fallback. Other failures on the first model don't start a retry. A rate limit, an overload or a server error is returned to the caller in the usual way.